**From analysis to manuscript with Claude Science: a checklist**

**Collect the files.** The figures, tables, and other files that Claude makes from your analysis and sends in the chat are called artifacts. When one is needed in a different format, ask Claude for it.

**Request a report.** Claude can write up the analysis with its numbers footnoted to their sources. If coauthors work in Word, ask for the report as a Word file.

**Know your LaTeX route.** A `.tex` file that Claude sends opens straight into an editor on Pro, Max, Ultra, and most Team plans. Enterprise users, and anyone whose file opens with an **Edit** button, select **Edit**, make the changes, and finish with **Done**. The LaTeX editor needs **Artifacts** on for Team and Enterprise plans.

**Confirm that the PDF matches your edits.** In the **Edit** route, **Done** saves the file and compiles a new PDF. A file that Claude made on your own compute is different: the changes are saved but not compiled, and you have to ask Claude for a new PDF.

**Trace the key numbers.** Ask Claude how a particular number or figure was made. Once Claude has run code with Claude Science, it can also check its work: run the Reviewer from the chat's activity panel, or turn on auto-review, keeping in mind that auto-review draws down your usage faster.

**Verify the results yourself.** Claude can make mistakes, so check each result before you rely on it in the manuscript.